**Q: Half our teams use Claude Platform and half use Claude Platform on AWS. Does the internal use step for the data retention exemption work the same on both?**

No. The Enterprise Frontier Safeguards (EFS, in beta) application can grant an exemption that lets an organization with Legacy zero data retention (Legacy ZDR) use supported Covered Models, the models that require data retention, under Legacy ZDR. It goes to eligible organizations set to internal use, and the way you set that differs. On Claude Platform, you mark the organization **Internal use** in the Verification Portal's setup prompts. On Claude Platform on AWS, and on Claude Models on Google Cloud (Anthropic managed), the portal never asks, so have your account team or support set it. Organizations with HIPAA readiness turned on aren't covered.